**Q: How do I point another project at my local checkout of `@anthropic-ai/sdk`? I use yarn on some projects and pnpm on others.**

Both are covered in the CONTRIBUTING.md of the Anthropic SDK for TypeScript. Linking has two halves: one command inside the clone, and one inside the package that will use it. Start by cloning:

```sh
$ git clone https://www.github.com/anthropics/anthropic-sdk-typescript
$ cd anthropic-sdk-typescript
```

With yarn:

```sh
$ yarn link
$ cd ../my-package
$ yarn link @anthropic-ai/sdk
```

With pnpm:

```sh
$ pnpm link --global
$ cd ../my-package
$ pnpm link --global @anthropic-ai/sdk
```

Here `my-package` stands for your other project. The command run in the clone takes no package name, while the one run in your project names `@anthropic-ai/sdk`.